**I've always let one insert-or-update on the email column handle both new and returning users. Does that habit carry over to Sign in with Claude?**

Only if it follows every rule of Step 5, the step of Sign in with Claude (beta) that creates or links the user's account. The same condition applies to an authentication library that links accounts by email address.

Those rules include looking up by the ID token's `sub` claim first, checking the `email_verified` claim, and comparing each address from the database with the `email` claim in code: only A to Z lowercased, whole addresses identical. If your upsert or library skips any rule, don't use it to link accounts.